# Worked Example: A Captioned Workshop with Subsessions in the Zoom Video SDK for Web

Suppose a developer plans a workshop app on the Zoom Video SDK for Web with captions and small groups. Two feature clients, `LiveTranscriptionClient` and `SubsessionClient`, supply the methods.

**Arrival.** The app watches `connection-change`, whose `ConnectionChangePayload` reports a changed connection state. Its roster follows `user-added` for joins, `user-removed` for departures and `user-updated` for updates, each carrying the array `ParticipantPropertiesPayload[]`.

**Captions.** On `LiveTranscriptionClient`, the app uses `setSpokenLanguage(language)`, `startLiveTranscription()` and `enableReceivingCaption(enable)`, the switch for captions. Captions arrive through `caption-message` (`LiveTranscriptionMessage`). The app also follows `caption-status` (`{autoCaption, lang?, ...}`) and `caption-enable` (`boolean`).

**Groups.** On `SubsessionClient`, `createSubsessions(names)` creates the subsessions, `getSubsessionList()` returns them as `Subsession[]`, and `openSubsessions(rooms)` opens them. An announcement goes out with `broadcast(message)`.

**Wrap-up.** `closeAllSubsessions()` closes the groups, and `stopLiveTranscription()` ends transcription.

**Errors.** The developer prepares a message for each of the seven `ErrorTypes` values. `INSUFFICIENT_PRIVILEGES` means host or manager is needed, and `IMPROPER_MEETING_STATE` means not in a meeting. Wrong parameters correspond to `INVALID_PARAMETERS`, a duplicated operation to `INVALID_OPERATION` and a locked property to `OPERATION_LOCKED`. The last two are `OPERATION_TIMEOUT`, for a timeout, and `INTERNAL_ERROR`, for an unavailable service.